**Finding and reading MCP resources**

To read a particular resource from an MCP server, Claude in a TypeScript Agent SDK session needs two strings, `server` and `uri`. It passes them to the tool named `ReadMcpResourceTool`, typed as `ReadMcpResourceInput`:

```json
{ "server": "<server>", "uri": "<resource-uri>" }
```

Seeing which resources connected servers make available is a separate job, handled by `ListMcpResourcesTool`. Its input type, `ListMcpResourcesInput`, has a single field, `server`, which may be omitted.